Dr. Okafor lectures on software engineering and would like to build a lab session around the workshop in which Claude plays Minecraft. Before planning it, she wants to know what terms the code is released under and whether anyone supports it.

The Agent Battle materials, in the `agent-battle/` directory of Anthropic's `anthropics/cwc-workshops` GitHub repository, are licensed under Apache 2.0. The Agent Battle README points to the `LICENSE` file for the text, and the repository's top-level README carries a matching header:

```
<!-- Copyright 2026 Anthropic PBC -->
<!-- SPDX-License-Identifier: Apache-2.0 -->
```

Agent Battle is a workshop demo that is not maintained and does not accept contributions. Security issues go to security@anthropic.com, with no commitment to fixes or timelines. It is also not an official Minecraft event: the Minecraft trademarks, characters and game are the property of Microsoft / Mojang, with which Anthropic is not affiliated.